`feedback` is the component of the Verity by Codacy plugin that sends the user's feedback about Verity to the Verity team. It passes the feedback on verbatim. The plugin's Claude marketplace listing sets a condition on its use: `feedback` is to be used only when the user explicitly asks to send feedback.